# Troubleshooting: when Claude's listed prices don't match your platform or model

**Symptom: a forecast added 1.1x for US routing on Amazon Bedrock, and the bill disagrees.**
Anthropic's 1.1x data residency multiplier covers US-only inference on the first-party Claude API, Claude Platform on AWS and Claude Models on Google Cloud (Anthropic managed), plus Claude in Microsoft Foundry deployments of the US Data Zone Standard type. Amazon Bedrock and Claude Models on Google Cloud (Google managed) are partner-operated and have independent regional pricing, so rebuild the forecast from their price lists.

**Symptom: Claude Opus 5.6 fast mode was budgeted at $8 input and $40 output per million tokens on Google Cloud.**
Check which offering the project uses. Fast mode is the premium option for faster output, and Anthropic's prices for Claude Opus 5.6 apply on Claude Models on Google Cloud (Anthropic managed). On the Google managed offering, Google Cloud sets fast mode prices, that model's included.

**Symptom: a 400 error appears after switching to Claude Opus 4.5.**
Look for `inference_geo`, the parameter that selects inference geography. Only Claude 4.6 and later models accept it. Remove it for anything earlier, and expect standard pricing on those models in all cases.

**Symptom: a model has a Batch API price but is marked retired.**
A retired model may remain available on other cloud platforms:

| Model | Still offered on | Listed batch input / output per million tokens |
| --- | --- | --- |
| Claude Opus 4.1 | Claude Models on Google Cloud (Google managed), Bedrock | $7.50 / $37.50 |
| Claude Opus 4 | Claude Models on Google Cloud (Google managed) | $7.50 / $37.50 |
| Claude Sonnet 4.5 | Amazon Bedrock (`bedrock-runtime`) | $1.50 / $7.50 |
| Claude Sonnet 4 | Claude Models on Google Cloud (Google managed) | $1.50 / $7.50 |